`compose.config.oidc.yaml` takes the email settings when self-hosted Claude Managed Agents runs with the quickstart's mock sign-in provider. In that setup it serves as the settings file, so the `mail` block (SMTP `host`, `from`, `recipients` and `username`) and the `console.url` address that alerts link to are added there. The SMTP password stays out of it and is set in the server's environment as `CMA_MAIL__PASSWORD`.